**Which MCP feature serves autocomplete lists, files, records and configuration?**

A client might need a list of documents to power autocomplete, the contents of a file, a record from a database, or some configuration data. Each of these is information to be read, with no action to perform. On a Model Context Protocol (MCP) server, the feature suited to all of them, and to any other read-only information a client requires, is the resource, an endpoint that exposes data through a URI.